**`New`, `Get` and `List` on `client.Beta.Messages.Batches`**

`client.Beta.Messages.Batches.New` creates a beta message batch in Anthropic's Go SDK by sending POST /v1/messages/batches. `Get` on the same service fetches one batch by ID from GET /v1/messages/batches/{message_batch_id}. Both return `*anthropic.BetaMessageBatch`. `List` calls GET /v1/messages/batches and returns `*pagination.Page[anthropic.BetaMessageBatch]`. Every one of the three takes its own params struct.

```go
// newParams:  anthropic.BetaMessageBatchNewParams
// query:      anthropic.BetaMessageBatchGetParams
// listParams: anthropic.BetaMessageBatchListParams
batch, err := client.Beta.Messages.Batches.New(ctx, newParams)
batch, err = client.Beta.Messages.Batches.Get(ctx, messageBatchID, query)
page, err := client.Beta.Messages.Batches.List(ctx, listParams)
```